**Decision guide: flexible `to_json` tool or dedicated schema?**

Developers extracting structured data with Claude on Amazon Bedrock can choose between two designs. A dedicated schema is a detailed JSON schema written for one extraction task. The flexible approach uses one generic tool, `to_json`, that accepts any object, with the desired fields described in the prompt. These questions help to pick between them.

**Is this a prototype or an experiment?** Choose the flexible tool. It frees you from constantly writing and managing large JSON schemas, and it reaches high-quality JSON output with far less setup.

**Is the extraction task simple?** The flexible tool works well here too. Pulling a title, an author and a list of topics from an article is a typical case.

**Do the data requirements change often?** This favors the flexible tool strongly, because a change of structure is only a change to the prompt. A count of topics, for instance, takes one added line and no schema edit:

```python
"num_topics": int # Number of topics mentioned
```

**Is the task a critical part of production?** Write a dedicated schema.

**Does the data have a complex nested structure?** Write a dedicated schema.

**Is the highest possible accuracy required?** Write a dedicated schema. The flexible tool's results are not quite as good as a dedicated schema's, and this is the case where the gap matters.

| Situation | Choice |
|---|---|
| Rapid prototyping and experimentation | Flexible `to_json` |
| Simple extraction | Flexible `to_json` |
| Frequently changing requirements | Flexible `to_json` |
| Critical production extraction | Dedicated schema |
| Complex nested data | Dedicated schema |
| Highest possible accuracy | Dedicated schema |